Amara is building a cloud-hosted agent that acts in her customers' accounts. They have already authorized it, and she is about to write her own storage and refresh logic for their login tokens. Vaults in Claude Managed Agents cover this job. As Anthropic described on April 22, 2026, a vault lets a cloud-hosted agent hold and reuse OAuth tokens at runtime. Amara registers a user's OAuth tokens once and references the vault by ID at session creation. The platform then injects the right credentials into each MCP connection, meaning each link to a Model Context Protocol server, and refreshes them on her behalf. She has no secret store to build and no tokens to pass around per call.